**Attribution lines in `prefix_diff.py`**

`prefix_diff.py` diffs each pair of consecutive captured Claude API requests to find edits that break preserved thinking, and its attribution lines name the site and first changed character while quoting the content involved:

```text
tools: lookup_order description changed at char 23: "...order by id." -> "...order by id. Today is 2026-09-02."
```

Because those quotations come from the captured requests, which are real conversations, the script's output is not safe to share.